**Self-test: true or false about Claude Platform workspaces**

A workspace separates API usage within an organization by project, environment or team. Decide on each statement before reading the answer.

**1. A busy workspace can be given more capacity than the organization has.**
False. Custom spend and rate limits exist to prevent overuse and to distribute resources fairly. They can keep a workspace under the organization's limits but cannot raise them.

**2. A workspace with no limits configured is unlimited.**
False. Limits that have not been set match the organization's.

**3. If three workspaces have limits whose total exceeds the organization's limit, the organization's limit still holds.**
True. Organization-wide limits apply at all times, whatever the workspace limits add up to.

**4. The Rate Limits API refuses a workspace limit that is higher than the organization's.**
False. The API stores the value, and enforcement uses whichever of the two limits is lower.

**5. The Rate Limits API is read-only.**
False. It reports current rate limits for the organization and its workspaces, and it also sets workspace rate limits programmatically.

**6. An Admin API response includes the `anthropic-workspace-id` header, which names the workspace behind a request.**
False. The header is omitted when the credential doesn't resolve to a workspace, and Admin API requests are an example.

**7. A 401 response tells you which workspace the caller's key belongs to.**
False. A request that fails before authentication completes returns without `anthropic-workspace-id`.